**Claude's reply in my tool-using app contains blocks that the end user never sees. Can I strip those before I add the reply to the history for the next turn?**

Leave them in. Continuing a conversation on the Claude Messages API means appending two entries to `messages`, in this order:

1. An `assistant` message whose `content` is the previous response's `content` array, unchanged.
2. The next `user` message.

During tool use, the `thinking` and `tool_use` blocks in that array must go back exactly as they came. For a reply that held only text, the history looks like this:

```json
[
  {"role": "user", "content": "Hello, Claude"},
  {"role": "assistant", "content": [{"type": "text", "text": "Hello!"}]},
  {"role": "user", "content": "Can you describe LLMs to me?"}
]
```

Filter blocks for display if you like, but keep the original array for the next request.